A paralegal who drafts contracts with Claude for Word finds one morning that every request fails with 401 Unauthorized. Her firm connects the Claude for M365 add-ins through an LLM gateway, using a gateway URL and an API token supplied by the IT team.

On a third-party platform, 401 Unauthorized, "Authentication failed" and "Invalid authentication token" all mean the same thing: the auth token is invalid or expired. For a gateway connection, her step is to confirm the token with the IT team. She does this before logging out, even if the error suggests signing out. Logging out deletes saved Outlook conversations, and it doesn't fix a 401 while the connection details and the sign-in stay the same. If IT issues a new token that can't be applied for her automatically, logging out and signing in again does help.